Legal numbers and deadlines belong to a particular regime, so Anthropic's Small Business plugin does not let skills present them as universal. A 15 September due date is a US federal estimated-tax date, which confines it to the US path. A 600 line for 1099-NEC is US federal law, so the skill must state that and use the figure only if the business's `Country` field is US; a generic "contractor threshold" does not exist. The principle that a legal threshold names its law is part of the plugin's currency and locale rule.